About twenty minutes is the time allotted for onboarding a new clinic student in Anthropic's legal-clinic plugin for law schools, with pauses allowed whenever the student wants. Five minutes go to clinic context drawn from the handbook, five more to the commands, and 8-10 to practice exercises, in that sequence, followed by verification habits. The walkthrough with this schedule is the `/ramp` skill, found in the anthropics/claude-for-legal repository.